# Design note: choosing sandbox values for Claude Desktop Code sessions

## Goal

Shell commands in Code sessions should stay inside the network sandbox, produced by `allowedEgressHosts`, and the filesystem sandbox, produced by `allowedWorkspaceFolders`. Commands that run without them can reach hosts outside `allowedEgressHosts`, change files outside `allowedWorkspaceFolders`, and read files that lie outside the working directories.

## Decisions

**Avoid the wildcard with no folder list.** Putting `*` in `allowedEgressHosts` while leaving `allowedWorkspaceFolders` unset causes Claude Desktop to turn on neither sandbox, so that combination is rejected.

**Examine locally configured devices separately.** Where the local configuration file is the only configuration a device has, two shapes of `allowedEgressHosts` can leave both sandboxes off: the key being unset, and a list made up entirely of object entries.

**Write folder entries that WSL can use.** A WSL Code session under `allowedWorkspaceFolders` starts only in or below a folder that an entry names inside the distribution. Those entries begin with `/` or `~`, where `~` refers to the distribution user's home directory. The distribution also needs the `bubblewrap` and `socat` packages.

**Handle machines that can't sandbox.** For devices where the sandbox can't run, the deployed configuration turns off Code. For SSH hosts, sessions are refused where the sandbox from the policy can't start.